Most of a contracts paralegal's week goes to reading agreements, marking up changes, pulling out key terms and preparing first drafts. He wonders whether other legal teams have handed any of this work to an AI tool, and which one.

Anthropic's webinar page "How legal teams put Claude to work" speaks to this. According to Anthropic, in-house legal teams and law firms had, over the preceding few months, put Claude Cowork to work on "the documents that eat the week." The page names four such tasks: contract review, redlining, extraction and drafting. That list matches the paralegal's workload item for item, and it applies on both sides of the profession, in-house departments and firms alike. The webinar is available on demand on claude.com, with Mark Pike, Legal Counsel at Anthropic, and Harry Liu, of Applied AI at Anthropic, as featured speakers.